The design-system skill belongs to the Design plugin, which Anthropic publishes in its knowledge-work-plugins repository on GitHub. Its job is to audit, document or extend a design system. The skill's description names three situations for using it: checking components for naming inconsistencies or hardcoded values, writing documentation that covers a component's variants, states and accessibility notes, and designing a new pattern that fits the system a team already has.